**I assume the carry theory behind the LSEG plugin's `/analyze-fx-carry` command lives in a skill and not in the command file. Is that right?**

Yes. The command, part of the partner-built LSEG Financial Analytics Plugin in the anthropics/financial-services repository, lays out the workflow and refers to the fx-carry-trade skill for domain knowledge on carry frameworks and risk metrics. It makes a second reference as well: CONNECTORS.md is where the available tools are listed. If you want to understand the carry frameworks and risk measures, read the fx-carry-trade skill. If you want to know which LSEG tools the command can draw on, read CONNECTORS.md.